**`"error"` and `"drop_block"`**

`"error"` and `"drop_block"` are the production choices for `prefix_mismatch_behavior` on Claude Fable 5.2. They apply when a request fails the prefix check, which catches edits to `system`, `tools`, or earlier messages. `"error"`, the default, returns a 400 error. `"drop_block"` needs the `thinking-binding-controls-2026-08-01` beta header and continues without the affected thinking blocks. It is a stopgap while you fix the edits, since dropping blocks can raise output tokens. Monitor the 400 errors or the `input_transformations` entries.